**A spent code and no connection to show for it**

Sometimes a back end ends up with nothing usable: the exchange with `auth.claude.com` timed out, the second try with the same authorization code was refused with `invalid_grant`, and a check shows the customer has no link to your app. That code can't be exchanged again, because each one works once. The operator, meaning the organization that runs the app, recovers in Linked billing (Claude Platform OAuth, beta) by going back to the pushed authorization request and running the flow from there.